`no route for host` and `refused inner TLS handshake` are both proxy log errors that trace back to mismatched configuration in a Claude Enterprise MCP tunnel install.

* **`no route for host`:** On Docker Compose, go through the names under `servers` in `config/tunnel-client.yaml` and add a route for each one to `config/mcp-proxy.yaml`.
* **`refused inner TLS handshake`:** Read `tunnel_domain` from the log line and compare it with the tunnel's page in claude.ai. If the two differ, correct the wrong tunnel domain or ID.

Apply the change after either edit.